A program manager named Ilse wants her Claude Code plugin to produce project status reports on its own. She already approved specific tools in advance for her commands and asks whether the autonomous part needs the same kind of list.

According to the tool-usage reference in the plugin-dev toolkit's mcp-integration skill, it does not. Agents have broader tool access than commands. They can use MCP (Model Context Protocol) tools autonomously without a pre-allowed list, and they can use any tool Claude determines is necessary. The reference does say that agents should document which tools they typically use.

Its example agent, `asana-status-updater`, has no `allowed-tools` field:

```markdown
---
name: asana-status-updater
description: This agent should be used when the user asks to "update Asana status", "generate project report", or "sync Asana tasks"
model: inherit
color: blue
---
```

Its process steps name `mcp__plugin_asana_asana__asana_search_tasks` and `mcp__plugin_asana_asana__asana_create_comment`.